**I only care about six people's saved Claude instructions, and I want a row for each even when they have nothing. What parameters do I send?**

Combine the two filters on the Compliance API user preferences endpoint (beta, Claude Enterprise organizations only). `user_ids[]` narrows the result to up to 10 user IDs, so six fits. `include_unset=true` widens it from the default, which is members with at least one value set and not withheld, to every current member, with `null` for unset or withheld values.

```bash
curl --fail-with-body -sS -G \
  "https://api.anthropic.com/v1/compliance/organizations/91012d09-e48b-438e-a489-1bebfd8fa6f9/user_preferences" \
  -H "x-api-key: $ANTHROPIC_COMPLIANCE_ACCESS_KEY" \
  -H "anthropic-version: 2026-10-21" \
  --data-urlencode "include_unset=true" \
  --data-urlencode "user_ids[]=user_01WxYzAbCdEfGhJkMnPqRsTu"
```

The example shows one ID. Send identical `include_unset` and `user_ids[]` values with every page, or the call returns 400 Bad Request.